A senior developer dreads automated feedback that holds up a rough prototype over trivial style points, yet she still wants real vulnerabilities caught. Deepgram, the speech-model startup, handles this through the way it instructs Claude. Code review at Deepgram runs through Claude on rubrics that encode where each project sits in its lifecycle. Claude is told explicitly not to block on nits, meaning minor points, while staying alert to security issues. Anthropic's case study describes a second everyday role too: Claude runs in Deepgram's Slack, where it is used for ambient briefings and standup recall.